**How to give a Claude Files API upload a limited lifetime from PHP**

These steps use the Anthropic PHP SDK, version 0.43.0 or later, where `$client->files` is called without a beta header.

1. **Wrap the data in a `FileParam`.** The class `Anthropic\Core\FileParam` builds the `file:` argument. Open a file and hand the resource to `fromResource`, or give `fromString` data you already hold, with a file name as its second argument.

```php
use Anthropic\Core\FileParam;

$fromDisk = FileParam::fromResource(fopen('upload_me.txt', 'r'), contentType: 'text/plain');
$fromMemory = FileParam::fromString($content, 'name.txt', contentType: 'text/plain');
```

2. **Convert the lifetime to seconds.** `expiresInSeconds` accepts a whole number no smaller than 3,600 (1 hour) and no larger than 7,776,000 (90 days). Counting begins at the upload. One day is 24 × 3,600 = 86,400.

3. **Pass the number with the upload.** This call is the only chance to set it, since the value cannot be changed later.

```php
$temporary = $client->files->upload(
    file: $fromMemory,
    expiresInSeconds: 86400,
);
```

4. **Print the resulting time.** The returned object has an `expiresAt` property. It is `null` when a file has no expiry, so the nullsafe operator `?->` lets the same line serve both kinds of file.

```php
echo $temporary->expiresAt?->format(DATE_ATOM), "\n";
```

5. **Send any messages before that time.** Once the file has expired, a message that references it fails.

Expiry does not guarantee that the data is deleted. Before depending on it for data handling, read File expiration at `https://platform.claude.com/docs/en/build-with-claude/files.md`.